Gabriela's retail company uses an identity provider other than Microsoft Entra ID. Her LLM gateway accepts only access tokens issued for its own address, and she needs Claude Desktop to ask for tokens with that audience.

The `resource` attribute of the `inferenceIdpOidc` object in Claude Desktop on third-party (3P), available since version 2.7032.0, sets the access-token audience of the gateway or proxy. Its value is an https URL or an AD FS relying-party identifier. It is meant only for use with `bearerTokenType` set to `access_token`, and only with an identity provider that supports RFC 8707. For Entra ID it stays unset.

```json
{
  "inferenceIdpOidc": {
    "clientId": "<client-id>",
    "issuer": "https://<issuer>",
    "bearerTokenType": "access_token",
    "resource": "https://<gateway-host>"
  }
}
```

Gabriela warns staff beforehand, because users must sign in again after `resource` changes.